From the office, a trust engineer at a used-bike marketplace can open flagged chats. From a café, the same laptop and the same token get a 403. Her company uses Claude Platform.

A 403 on a Safety Cases API message read (a request to read a flagged message) on Claude Platform has several things to check. The request must send an access token for flagged messages. That token needs the `flagged_messages:read` scope, and its user or service account needs the admin role. Environment variables holding other credentials should be cleared:

```bash
unset ANTHROPIC_API_KEY
unset ANTHROPIC_AUTH_TOKEN
```

Finally, an organization that has an IP allowlist must send the request from an address on that list. Her token works at the office, which points to the allowlist. She repeats the read from an allowed address.